The toolset's `web_fetch` entry in Claude Managed Agents accepts a smaller set of options than the `web_fetch` tool in the Messages API. Two kinds of setting go there: `max_content_tokens`, which limits fetched content, and domain lists, which cannot include paths. Three settings are not available for web fetch in Managed Agents at all: `citations`, `max_uses` and `cache_control`.